**Creating the /interview-findings skill**

`/interview-findings` is an example of a custom skill built from a finished interview synthesis task in Claude Cowork. You first tell Claude your own rules for the task, such as your taxonomy and your quote format, and then send this prompt:

```
Make what we've done in this task so far into a skill called /interview-findings.
```

Review the resulting skill, and save it if Claude hasn't already done so. From then on, the skill runs with your standards.